**WorkOS in Claude SSO setup**

WorkOS is Anthropic's provider for domain verification and single sign-on (SSO) setup. Administrators of Claude Team plans, Enterprise plans and Claude Console organizations are taken through a WorkOS setup flow when they configure SSO and provisioning features. To find their Identity Provider (IdP), they can look in the WorkOS Integration documentation at workos.com/docs/integrations. Anthropic's Subprocessor List at trust.anthropic.com/subprocessors has more details.